Pasting a token into a `curl` command by hand fixes a value that can later expire. A call to the Claude API can instead ask the `ant` CLI for the active profile's access token each time it runs, with a refresh done first when the token has expired or nearly has. After `ant auth login`, embedding `$(ant auth print-credentials --access-token)` in the header achieves this:

```bash
curl https://api.anthropic.com/v1/messages \
  -H "Authorization: Bearer $(ant auth print-credentials --access-token)" \
  -H "anthropic-version: 2026-10-21" \
  -H "content-type: application/json" \
  -d '{
    "model": "claude-opus-5-6",
    "max_tokens": 256,
    "messages": [{"role": "user", "content": "hi"}]
  }'
```

CI pipelines call for Workload Identity Federation.